You don't have to assemble a base URL out of a project, a location and a workspace ID by hand, or resolve Google credentials yourself, when Python or TypeScript code calls Claude Models on Google Cloud (Anthropic managed). A beta SDK client handles both jobs. TypeScript gets it with `npm install @anthropic-ai/google-cloud-sdk`, and Python gets it with `pip install -U "anthropic[google_cloud]"`. In both languages the client is named `AnthropicGoogleCloud`.